An organization's ramp limit for a model on the Claude API equals its highest per-minute usage of that model in the recent past plus a step. The limit caps how fast token usage can grow: each minute, usage can go up to one step above that peak. As successful usage sets higher peaks, the ramp limit climbs with it. The climb ends at the organization's rate limit, where the ramp limit stops rising.